A site physician learns that one of her trial participants had a serious medical event. She doubts the study drug was involved, and the event already appears in the investigator brochure, so she wonders whether she can wait to pass it along.

She cannot wait. The FDA clinical protocol template in Anthropic's clinical-trial-protocol skill quotes 21 CFR 312.64(b): "An investigator must immediately report to the sponsor any serious adverse event, whether or not considered drug related, including those listed in the protocol or investigator brochure and must include an assessment of whether there is a reasonable possibility that the drug caused the event." Neither of her reasons removes the duty. Her view on causation goes into the report as the required assessment. The regulation treats serious events that are study endpoints differently, but this event is not one, so she reports it to the sponsor immediately.